**Borrowing another project's effort setting**

A level that suited a support bot says little about a coding agent, and a level measured on one Claude model says little about another. Effort curves on the Claude API are specific to both workload and model. Each project should retain its sample requests and its outcome check for reuse, then re-sweep whenever it migrates models, makes a major change to the prompt, or sees its workload shift.